**Q: My decoded Entra token says `"ver": "1.0"`. Harmless detail? I'd like to move on to the Anthropic federation rule.**

Stop and sort it out first. Anthropic's setup for Workload Identity Federation with Microsoft Entra ID assumes v2.0 tokens, and a v1.0 token has different claim names and values. A rule written for v2.0 claims is aimed at a token shape you don't have.

The version comes from the app registration that represents the Claude API audience. With `requestedAccessTokenVersion` set to `2`, Entra issues v2.0 tokens for that audience. In the Azure CLI, `az ad app update` sets it with `--set api.requestedAccessTokenVersion=2`. A `1.0` value can turn up when you reuse an existing registration that emits v1.0 tokens, so check whether yours was inherited.